**Q: Is an MCP server the only way a Claude Enterprise plugin gives Claude outside tools? That's what I was told.**

No, there is a second component for that. A plugin is a package that extends Claude for your organization's members, and it can hold any combination of component types. Two of them reach outside tools:

- **MCP server:** a Model Context Protocol connection from Claude to tools and data in another system, such as a CRM.
- **CLI:** a command-line program that the plugin lets Claude run.

Pick the MCP server when Claude needs to connect to another system, and the CLI when the tool is a program to run. One plugin can include both. In a Plugins API response, an MCP server appears in `components` like this:

```json
{ "type": "mcp_server", "name": "crm", "description": null }
```